**Why Google mentions sending email when connecting Claude**

Someone linking their mailbox to Claude sees email sending permissions listed on Google's OAuth screen. The permission is real: Claude is able to send new messages, reply, and forward. By default, though, nothing goes out until the user explicitly approves that action, unless Claude is running in Auto mode. For members of Team and Enterprise plans, whether that per-action prompt can be skipped is the owners' decision. These rules govern Claude's Gmail connector.